**`role` in Inference hooks messages has two values**

`role` on each entry of an Inference hooks `messages` array is either `user` or `assistant`. Tool results fall under `user`, which matches the content model of the public Messages API. The two roles are not guaranteed to take turns: if every block in a turn is excluded from the transcript, that turn is omitted entirely. An AI security server for Inference hooks, available only to Claude Enterprise organizations, should not assume strict alternation.